A game studio's tools team runs an in-house build server that developers add to Claude Code themselves, and another server arrives inside a plugin. Both offer packaged procedures that nobody can see, so people paste them in from a wiki.

These procedures are MCP skills from Model Context Protocol servers that aren't claude.ai connectors. For Team or Enterprise members who sign in with `/login`, the studio's administrator turns them on by setting `disableDirectMcpSkills` to `false` in managed settings, in the highest-ranked admin source the studio uses. The key covers plugin servers as well. For cloud sessions, the value goes in server-managed settings, after the administrator checks how those affect device settings.

This is appropriate only if the administrator trusts the servers that members add, because a skill's instructions or code can make Claude take unintended actions, prompt injection included.